**The `data` array returned by List Memories (Amazon Bedrock)**

`data` is the array in a List Memories response, in the Claude API beta on Amazon Bedrock, and it holds one page of results. Its items have the type `BetaManagedAgentsMemoryListItem`. Each one is either a `memory` object or, when the request set `depth`, a `memory_prefix` rollup marker that groups deeper memories. Items are returned in a stable, server-defined order.